Jumping ahead puts data at risk when an organization winds down the Google Cloud bucket that holds its Sealed Safety Data. Workspaces move off the bucket only after their open Safety Cases have been answered and have closed. Test requests then show whether objects are still landing. Once they aren't, pipelines that apply the setup file are halted, the Anthropic account team is asked to confirm that Anthropic is finished with the bucket, and Anthropic's grants alone are removed. That order is how you stop using customer-owned storage in Enterprise Frontier Safeguards (EFS, in beta).